The Files API workflow in the Anthropic Python SDK consists of an upload followed by a reference. First, `client.files.upload(file=...)` stores the file and returns an object whose `id` identifies it. Second, `client.messages.create(...)` passes that ID as `file_id` in a content block with source type `"file"`.

```python
uploaded = client.files.upload(file=Path("report.pdf"))

response = client.messages.create(
    model="claude-opus-5-6",
    max_tokens=16000,
    messages=[{"role": "user", "content": [
        {"type": "text", "text": "Summarize the key findings in this report."},
        {"type": "document", "source": {"type": "file", "file_id": uploaded.id}},
    ]}],
)
```

Later calls can reuse `uploaded.id` with no new upload. This form needs SDK 0.124.0 or later and no beta header, and it doesn't run on Amazon Bedrock or Google Vertex AI.